Code that reads raw server-sent events from a streaming Claude Messages API request can meet small events whose entire data is `{"type": "ping"}`. One might land, for example, between a `content_block_start` event and the first `content_block_delta` of a text block. How many arrive is not fixed, and they may be scattered across the whole response. These are `ping` events, sent with the line `event: ping`, and a parser for Claude streams should expect them in any quantity.